**Q: Okay, so an agent with memory avoids its old mistakes. Why does Rakuten talk about this as if the whole company gets smarter?**

Yusuke Kaji, General Manager of AI for Business at Rakuten, argued in a Q&A with Anthropic on Claude Managed Agents that when agents retain memory at scale, "the organization itself learns." Institutional knowledge, he said, is currently fragmented across people, documents and systems. With agent memory, any insight gained by one agent becomes available to the entire system, so "Individual learning becomes organizational learning instantly." Kaji added that the new categories of work this opens up are not just harder tasks, but tasks that require the full breadth of what the organization knows.